**Q: I listed `AskUserQuestion` in my subagent's `tools` field so it could check in with me, but Claude Code never lets it. What did I get wrong?**

Your syntax isn't the problem. Claude Code removes certain tools from every subagent other than a fork, even when the `tools` field lists them:

- `AskUserQuestion`
- `CodeHost`
- `EndConversation`, which can end only the main conversation
- `EnterPlanMode`
- `propose_skills`
- `ScheduleWakeup`
- `WaitForMcpServers`
- `Workflow`

The same filter removes two more tools conditionally: `Agent` when the subagent is at the depth limit, and `ExitPlanMode` unless its `permissionMode` is `plan`. Forks skip this filter and receive their parent conversation's exact tool pool.